**Q: My organization manages its own encryption keys. I assumed that meant Claude Science couldn't run on our laptops or servers at all. Is that true?**

No. In an organization that uses customer-managed encryption keys (CMEK), an Owner can let members run Claude Science code on their own computers and on machines reached over SSH. The exception is a key that covers only some workspaces, in which case the option isn't available.

There is one limit to tell members about. Code runs on these machines only when members send their messages from the Claude desktop app on their computer. Messages sent from the web or from a phone don't run code there.